**I need an allowlist of exact model strings for a validation check before we send thinking-off requests. What belongs on it?**

These ten IDs support turning off thinking on the Claude Messages API, written here as a Python set:

```python
THINKING_OFF_MODELS = {
    "claude-haiku-5-5",
    "claude-haiku-4-5-20251001",
    "claude-sonnet-5-5",
    "claude-sonnet-5",
    "claude-sonnet-4-6",
    "claude-opus-5",
    "claude-opus-4-8",
    "claude-opus-4-7",
    "claude-opus-4-6",
    "claude-opus-4-5-20251101",
}
```

Two of them carry a date suffix, so copy those in full. Claude Sonnet 5.6 is absent because it always thinks. Membership doesn't tell you which `thinking.type` value to send: Claude Sonnet 5.5 takes `"between_tools"`, while Claude Haiku 5.5 and Claude Opus 5 take `"disabled"`, and those three need `high` effort or lower. Your check should cover the value and the effort level too.